Scripts written against other parts of the Claude Admin API often authenticate with an Admin API key in `x-api-key`, and that pattern does not carry over to Workload Identity Federation (WIF). Even a read-only call that lists service accounts, federation issuers or federation rules will not accept the key, and neither will a call that creates or updates them. These endpoints take an OAuth bearer token, from an interactive login or from federation, that carries the `org:admin` scope.